**`get_tenant_id.py` and running the Python bootstrap server on a real tenant**

`get_tenant_id.py` is a helper script in the Python bootstrap reference server for Claude in Office, found in Anthropic's anthropics/financial-services repository. Given your own company email address, it finds your Entra tenant ID. It is the second of four steps for running the server against a real Entra tenant: install the requirements, look up the ID, export it as `TENANT_ID`, and launch `app.py`.

```bash
pip install -r requirements.txt
# Find your tenant ID:
python get_tenant_id.py you@yourcompany.com
export TENANT_ID=<your-tenant-guid>
python app.py
```